An internal communications writer is drafting the announcement for a company AI launch. Her first version promises streamlined output, and it reads flat to her. She wants to see what wording another employer settled on.

Jamf named its internal AI adoption campaign "Work on What Matters," and it chose the vocabulary on purpose. In Anthropic's case study of Jamf's Claude Enterprise rollout, Melissa Dunham, Jamf's Senior Director of Information Technology, explained: "We deliberately avoid words like 'efficiency' and 'optimize,' which feel corporate and cold, in favor of language like 'focus on what only you can do' and 'reclaim your time.'" The campaign focused on what employees could reclaim rather than what they could optimize. For the writer, the practical pattern is Jamf's swap of those two avoided words for phrases addressed to the individual employee.